`ffplay` can play a mono raw PCM file captured from the Zoom Video SDK for Windows, as the Zoom plugin's Raw Audio Capture example shows. In the command, `-f s16le` specifies signed 16-bit little-endian PCM, `-ar 32000` sets the sample rate to 32000 Hz, and `-ac 1` selects mono. The file played here is `audio.pcm`.

```cmd
ffplay -f s16le -ar 32000 -ac 1 audio.pcm
```